**Does `*.example.com` in a Managed Agents allowlist cover the root domain too? I figured a wildcard catches everything.**

It does not. In the `allowed_hosts` list of a Claude Managed Agents environment with `limited` networking, `*.example.com` matches every subdomain of `example.com` but not `example.com` itself. The bare form is just as strict in the other direction: `example.com` matches only that exact host, so it does not match `www.example.com`.

To reach the root domain and all its subdomains, list both entries:

```json
{
  "networking": {
    "type": "limited",
    "allowed_hosts": ["example.com", "*.example.com"]
  }
}
```

Because `limited` denies by default, a host that matches no entry and is not opened by `allow_package_managers` or `allow_mcp_servers` stays blocked.